**Is there a standard test prompt for a freshly built MCP tunnel?**

Yes. After building the Docker Compose quickstart stack for MCP tunnels on Claude Platform (research preview), create a session in the Claude Console with an agent that has your tunnel attached (**Subdomain** `echo`, **Path** `mcp`). Then send this message:

> Use the hello tool to greet tunnel.

The `hello` tool belongs to the sample MCP server running privately in the `hello-mcp` container. Success looks like a tool call in the session, followed by the result of that call. Once you see both, the tunnel is verified end to end and you can move on to routing your own server.